While tidying up a workstation, Declan, a systems administrator, spots a background process called mcpdo that has been running for hours. He wants to know whether it is a leftover and whether another person logged into the machine could piggyback on it.

The process is the mcpdo daemon, part of the MCP Inspector (v2). It is meant to be long-lived, and it holds live connections while it runs, which explains why it stays up. Two things guard it: a token, and file permissions limited to the same user. For Declan's review, the practical point is that the daemon carries active connections and belongs in his inventory of sensitive processes, and that its file permissions are scoped to the user it runs as.